# Planning memo: overnight review tagging with Claude JSON outputs

**Job.** Each night we tag customer reviews using JSON outputs, the structured outputs feature that makes Claude's response follow a JSON schema. The draft plan writes the product's name into a schema `description`, which produces one schema per product.

**Problem with the draft.** The Claude API compiles a JSON output schema before Claude runs, and it compiles after any schema change, `description` text included. Many different schemas can use up our organization's share of compile time. Requests then return a 429 `rate_limit_error` with the code `schema_compilation_rate_limit_exceeded`, and schemas compiled earlier can get it too. The responses available are retrying later and sending fewer different schemas.

**Decision 1: one shared schema.** We remove product names from descriptions. This doesn't eliminate compilation, because it can recur for an identical schema, and a large schema can add latency.

**Decision 2: submit as a batch.** If a batched request meets that 429, or a 529 `overloaded_error` caused by busy compilation, the API keeps retrying it until the batch expires.

**Decision 3: check the environment before setting a send rate.** These errors are more likely, even with a single schema, in three situations:

- The request runs on Amazon Bedrock or on Claude Models on Google Cloud (Google managed).
- The organization has HIPAA readiness enabled.
- The workspace has a customer-managed encryption key.

Requests in any of those situations should be sent more slowly.

**Monitoring note.** Amazon Bedrock and Claude Models on Google Cloud (Google managed) report an exhausted compile share as a 529 error, so an alert that watches only for 429 would miss it there.